# `ask-session` (deprecated tool policy value)

`ask-session` is a tool policy value that Claude Desktop v1.40609.0 (2026-08-27) deprecated in favor of `ask`. It appeared in three places: `builtinToolPolicy`, `orgPluginSettings[].tools[].permission` and `managedMcpServers[].toolPolicy`. The value was accepted until October 7, 2026, 12:00 PM Pacific Time. After the cut-off it counts as unrecognized, with a result that depends on the location: `ask` for a built-in tool, `blocked` for a plugin-delivered tool, and an invalid entry for a managed MCP (Model Context Protocol) server.